**I've run content pipelines for years, and quality usually drops once one prompt carries too many requirements. Did AirOps report on that with Claude, and does it use the models for anything besides writing?**

It reported on both. CEO Alex Halliday said in Anthropic's AirOps case study that his team found Claude "reliably handled complex requirements without losing coherence." He called that a key factor for content workflows, where a single generation step might involve brand voice guidelines, SEO constraints, competitive positioning and factual grounding simultaneously. Beyond generation, AirOps uses Opus and Sonnet models to help design and configure content workflows for customers within its platform. The case study gives no version numbers for these models.